A fitness studio's mobile engineer, Tomás, is planning live classes in the studio's iPhone app. He has four open questions: whether to keep Zoom's standard meeting screen or design his own, how sign-in works, how an instructor opens a class as host, and how the meeting fits the app's mobile lifecycle.

All four fall within the stated scope of `zoom-meeting-sdk-ios`, a skill in the partner-built Zoom plugin for Claude. Its description reads: "Use when embedding Zoom meetings in iOS with default/custom UI, PKCE + SDK auth, host start with ZAK, and mobile lifecycle handling." That maps onto his list directly. The screen choice is default or custom UI, sign-in combines PKCE with SDK authentication, the instructor's host start uses a ZAK, and mobile lifecycle handling covers the last question.